The policy-monitor sweep in the privacy-legal plugin of Anthropic's claude-for-legal GitHub repository reads saved PIAs (Privacy Impact Assessments) as one of its output types. From each PIA it extracts the data categories processed, the purposes, the third parties and subprocessors involved, retention periods, user rights implications, and any conditions placed on the processing. It then flags any of those items that is not present in the current privacy policy commitments.